**Retrospective: one improvement cycle on a reporting Agent Skill**

This illustrative review follows a team through a round of changes to an existing Agent Skill, the `SKILL.md` instructions Claude uses for regional sales reports.

**What happened.** Claude B, the instance doing real work with the Skill loaded, wrote a query but left test accounts in, although the Skill mentioned the rule. The author took this to Claude A, the expert instance that helps refine the instructions.

**Options considered.** The discussion covered three fixes that Claude A might recommend for an overlooked rule: reorganize so rules are more prominent, restructure the workflow section, or strengthen the wording from "always filter" to "MUST filter." The author applied the refinements and tested again with Claude B on similar requests.

**What worked.** Each party supplied something different. The author knew the domain, Claude A identified what an agent needs, and Claude B exposed the gap through real usage. The edit rested on observed behavior rather than an assumption. The rhythm also matched the hierarchical pattern used when the Skill was created, alternating among refinement with Claude A, testing with Claude B, and observations carried back to Claude A.

**What was missing.** Only the author had used the Skill, so anything outside one person's usage patterns went unseen.

**Actions.**
- Share the Skill with teammates and observe their usage.
- Ask whether it activates when expected, whether the instructions are clear, and what is missing.
- Incorporate that feedback.
- Repeat the observe-refine-test cycle as new scenarios arise.